Section 2 of the Binder Gauntlet back-tests page, `binder-gauntlet/backtests.md`, is a public panel of marketed, clinical-stage and research small proteins with their computed descriptor ranges. It serves as the reference half of Part B of the `binder-gauntlet` skill, called the "developability profile". The skill reports a design's own numbers against these reference values, which is what the skill's Principle 4 asks for.